**354 operations, 213 paths, 47 tags**

A total of 354 endpoint operations, spread across 213 path templates and sorted into 47 tags: these are the coverage figures that the partner-built Zoom plugin for Claude reports in `skills/rest-api/references/phone.md`. A tag there is a named group of operations, such as Accounts or Voicemails. The three numbers describe the Zoom Phone API.